Files found in an S3 bucket under `desktop/year=<YYYY>/month=<MM>/day=<DD>/hour=<HH>/minute=<mm>/` are where Claude Desktop on third-party (3P) logs land when the OpenTelemetry Collector stores them in S3. They are OTLP (OpenTelemetry protocol) JSON files, and they show up after the collector has been restarted and a user has run a task or a Code session. What writes them is the collector's S3 exporter, defined as `awss3/claude` with the settings `s3_prefix: desktop` and `marshaler: otlp_json`.